**Build log: a model picker for an admin panel, using the Claude API from PHP**

The panel needed a dropdown of model IDs and, for the selected model, the size of its context window.

**Client setup.** Our API key isn't scoped to a single workspace. The PHP SDK allows `workspaceID:` on each `create()` call, or a middleware that sets `anthropic-workspace-id` for the whole client. We chose the middleware so that the value lives in one place. Where a `create()` call passes `workspaceID:` anyway, that value takes precedence.

```php
use Anthropic\Client;
use Psr\Http\Message\RequestInterface;
use Psr\Http\Message\ResponseInterface;

$workspaceMiddleware = function (RequestInterface $request, callable $next): ResponseInterface {
    if (!$request->hasHeader('anthropic-workspace-id')) {
        $request = $request->withHeader('anthropic-workspace-id', 'wrkspc_...');
    }

    return $next($request);
};

$client = new Client(requestOptions: ['middleware' => [$workspaceMiddleware]]);
```

A middleware is a function of the request and a callable `$next`, returning a `ResponseInterface`. The client receives a list of such functions under the `'middleware'` key.

**The dropdown.** `$client->models->list()` returns a page, one portion of the listing. `getItems()` would have filled the dropdown from the current page only, so we used `pagingEachItem()`, which fetches every model:

```php
$ids = [];
foreach ($client->models->list()->pagingEachItem() as $model) {
    $ids[] = $model->id;
}
```

**The detail line.** After an administrator picks an ID, the panel fetches that one model. The context window is the property `maxInputTokens`.

```php
$model = $client->models->retrieve($id);
echo $model->maxInputTokens, "\n";
```